**Q: A friend told me the Public Holdings page in the Claude marketplace advertises zero commissions and even some kind of money back on options. Did I hear that right?**

You heard correctly. The listing for Public Holdings, the connector that brings a Public investment portfolio into Claude, says: "There are no commissions, and you can earn rebates on every stock and ETF options contract you trade." Two points are worth keeping straight. The rebate statement is tied to options contracts on stocks and ETFs, and it is worded as something you "can earn." Both the no-commission statement and the rebate statement are claims made by the Public Holdings listing itself.